The Mobile app restriction setting is an organization control on Claude's Team and Enterprise plans. It determines whether members can use Claude Mobile apps, and Claude in mobile browsers on phones and tablets, with their work account. Owners, Primary Owners, and users in custom roles with Owner access can change it. Applying a restriction to specific roles instead of the whole organization is available only on Enterprise plans. Claude Desktop and Claude in a computer's browser are not affected by the setting.